Not every caller can reasonably implement AWS SigV4 request signing; a quick script and code running in a browser are typical examples. Claude Platform on AWS, where Anthropic operates the Claude API through AWS infrastructure, supports such callers with a temporary credential. You mint it with the per-language token-generator package and hand it to the client through `api_key`. This credential is the short-term API key, and its lifetime never exceeds 12 hours.